# Troubleshooting: `400` with `plugin_not_available` on Update Bundle Plugins

**Applies to:** the Claude Tag API beta (`experimental-claude-tag-2026-10-21`), Claude Enterprise organizations only.

**Symptom:** an update to a Claude Tag Bundle's plugin list fails, and none of the requested changes are saved.

**Cause:** at least one added plugin failed a condition. "Added" means the Bundle doesn't already hold it, and only those plugins are checked. One refusal stops the whole request from being stored.

Go through these questions for each added plugin:

| Question | Answer that blocks adding |
| --- | --- |
| Who owns it? | Neither your organization owns it nor Anthropic publishes it. A member's own plugin is refused. |
| Is its Anthropic-published marketplace hidden by your organization? | Yes |
| Does this Anthropic-marketplace plugin need the marketplace added, or approval, in claude.ai? | Yes, and that hasn't happened |
| Does content scanning withhold it? | Yes |
| Does a group of members have its own installation setting for it? | Yes |
| Did an administrator set it to `not_available`? | Yes |
| With no organization-wide setting, did an administrator set the marketplace default to `not_available`? | Yes |
| Are skills turned off in claude.ai? | Yes, unless Anthropic publishes the plugin for Claude Tag |

**A misleading clue:** a plugin's setting may read `not_available` simply because nobody has chosen one. That state doesn't block adding, so find out whether an administrator actually set the value.

**A separate obstacle:** organizations with restricted changes might be unable to add any plugin at all.